**Renewing a Zoom access token five minutes early**

Five minutes, or 300000 ms, is the margin that the example client leaves before its Zoom access token expires. At that moment it runs three steps in order: get a new token, shut the existing socket with the normal-closure code 1000, and connect again on a new token.

```javascript
await this.getAccessToken();
// Close and reconnect with new token
this.ws?.close(1000);
await this.connect();
```

Those lines are the body of `refreshToken()`, which `scheduleTokenRefresh()` triggers with a timer. Both are methods of `ZoomWebSocketClient`, the partner-built Zoom plugin's complete example in Anthropic's knowledge-work-plugins repository.